**Why write prompts can disappear after a Claude Desktop update**

Once devices reach Claude Desktop 19.39161.1 for tasks, or 20.12914.0 for Code sessions, most local Microsoft 365 connector write tools can run with nobody asked, so any prompt an administrator wants to keep should be configured ahead of the update. Leaving `autoModeEnabled` unset doesn't prevent this for new Code sessions. The eight send tools, `outlook_delete_event`, `outlook_respond_to_event`, and `outlook_set_vacation` keep their per-call prompt unless `toolPolicy` allows them. The mode responsible, and the default for new Code sessions, is Auto mode.